**Order of steps inside a `navigate` handler**

A `navigate` handler is the code in your application that serves `navigate` calls from Claude's browser use tool (`browser_toolset_20260801`). It starts by recognizing three history keywords in `url`: `"back"`, `"forward"`, and `"reload"`. Next, it reads an address that lacks a scheme as `https://`. Only after those two steps does it parse the URL and refuse schemes other than `http` or `https`. One more check comes after redirects, when the handler compares the resulting host with your domain allowlist, the list of hosts the browser may reach.